Claude in Chrome is a Claude extension for the Chrome browser through which users can instruct Claude to take actions on their behalf inside the browser. Anthropic announced it as a pilot on August 25, 2025. The pilot started as controlled testing with trusted users: 1,000 people on the Max plan, with a waitlist for those who wanted to join. Anthropic said it would expand access gradually as it developed stronger safety measures and built confidence through the limited preview.